An account executive is preparing for a renewal call. She cares less about individual tickets than about the customer's record and the people attached to it, and she asks a colleague whether Claude can reach those in the company's support system, which is Pylon.

The Pylon integration in the Claude Marketplace has tools beyond support issues. Three of them work with accounts: search_accounts, get_account, and update_account. Two more retrieve people: get_contact for contacts and get_user for users. The listing shows an update tool and a search tool for accounts, while contacts and users each appear with a get tool only. So she would look to search_accounts and get_account for the customer's account and to get_contact for a contact. These five make up half of the Pylon integration's ten tools, and the other five handle issues.